`claudeAiImport.automatic3pImport` copies sessions in third-party (3P) Claude Desktop deployments, and v5.11492.0 (2026-11-12) changed how the copies resume. Most Cowork and Chat sessions that it copies from that version on continue at the user's first message, with no "Continue this conversation?" prompt. Code sessions still ask, and so do sessions that earlier versions copied.